A data analyst copies a one-line launch command from a tool's setup notes and wants Claude in VS Code to use that tool. He used to break the line into pieces by hand before filling in the form.

The place for this is the MCP dialogs of the Claude Code extension for VS Code, where MCP servers, which give Claude extra tools, are added and inspected. Claude Code 2.1.336, released December 3, 2026, improved them in three ways. Pasting a plain command line into the Command field splits it. Signing in to a claude.ai connector reports how the sign-in ends. And in the extension's new look, each server's page displays its scope and address, so he can confirm what he added. That last improvement is specific to the new look.